Snowplough routing for a small county runs from a single VM for most of the year. Its developer wants the simplest tunnel deployment now, with a way to avoid depending on one machine once winter comes.

The Docker Compose install of MCP tunnels on Claude Platform suits both stages. It deploys the tunnel stack as hardened containers on one host, such as his VM, with `cloudflared` and `mcp-proxy` as the running services. For availability, the same configuration can be replicated across multiple hosts, so he can add machines before the first storm.

MCP tunnels on Claude Platform are in research preview, so his first step is requesting access at https://claude.com/form/mcp-tunnels. Each host needs Docker and Docker Compose installed. The compose file is one reference approach, which he is responsible for adapting to his organization's security requirements.